**What changed in Claude Code's OpenTelemetry output in June and early July 2025?**

*I maintain our telemetry dashboards and remember Claude Code's OTel interval being one second. Did that change, and when did the terminal and active-time data show up?*

The one-second default was replaced early on. Claude Code 1.0.8 (June 2, 2025) increased the default OpenTelemetry (OTel) interval from 1s to 5s.

New data arrived in two later releases. Version 1.0.28, dated June 24, 2025, added the attributes `terminal.type` and `language` to OpenTelemetry logging. Version 1.0.39, dated July 3, 2025, added an Active Time metric. Those attributes come from installations at 1.0.28 or later, and Active Time from 1.0.39 or later.